`mcpServerName` is the builder field that ties an MCP toolset to a declared server in Claude Managed Agents (beta). It belongs to `BetaManagedAgentsMcpToolsetParams` in the Anthropic Java SDK, and its value matches the `name` passed in `addMcpServer`. Adding that toolset with `.addTool(...)` gives the agent the server's tools.

```java
// On AgentCreateParams.builder()
.addMcpServer(BetaManagedAgentsUrlMcpServerParams.builder()
    .name("github")
    .url("https://api.githubcopilot.com/mcp/")
    .build())
.addTool(BetaManagedAgentsMcpToolsetParams.builder()
    .mcpServerName("github")
    .build())
```